**Claude clicked, typed and took a screenshot in one turn. How many cache breakpoints should that turn get?**

One, on the turn's last `tool_result` block. Several computer use calls in a single turn form a batch action, and multiple `cache_control` breakpoints inside a batch act as one while each still counts toward the limit of four. Marking all three results would spend three slots for the effect of one.

A good allocation for prompt caching across the whole loop:

- One breakpoint after the system prompt and tool definitions.
- Up to three on the most recent turns, one per turn, each on that turn's last `tool_result`.

Advance the recent-turn breakpoints every turn as the conversation grows.